**Our runbook for the Anthropic Terraform provider says to run `ant profile list` before the org login. Why that step first?**

The organization login changes which profile of the `ant` CLI is active. This command gives the beta provider the organization-level credential that organization resources, such as service accounts, need on the Claude API:

```sh
ant auth login --profile admin --scope org:admin --base-url https://api.anthropic.com
```

It also switches the active profile to `admin`. Running `ant profile list` beforehand shows the current one, marked `*`. Write that name down so you can reactivate it later, since Managed Agents resources need a credential that acts in one workspace. Check your role too: the login works only for an organization admin.